`display` is a field of the Claude Messages API `thinking` parameter that sets what each `thinking` content block returns. It works with `type: "adaptive"` (adaptive thinking) and with `type: "enabled"` (manual extended thinking). The value `"summarized"` fills the block's `thinking` field with a summary of the thinking. The value `"omitted"` returns the block with that field empty.

```json
{"thinking": {"type": "adaptive", "display": "summarized"}}
```